**I made a bunch of artifacts in Claude chats back in spring 2026, and none of them show up in my export's artifact list. Did I lose them?**

Their absence from the list is expected. Artifacts made in a chat before September 16, 2026 are called legacy artifacts, and the artifact list in a Claude data export doesn't include them. Look in the conversation instead: the text of a legacy artifact is usually in its chat, and the export includes your conversation data. "Usually" isn't a guarantee for every one.

Deleted artifacts are the other group omitted from the list, so anything you removed won't appear there either.